**`CLAUDE_ASYNC_AGENT_STALL_TIMEOUT_MS` in the Claude Agent SDK**

`CLAUDE_ASYNC_AGENT_STALL_TIMEOUT_MS` sets a stall watchdog, which fires when a subagent stops producing output. It is not a deadline on total runtime, and the Claude Agent SDK offers no per-subagent wall-clock deadline at all. To bound a subagent's work, cap its turns by setting `maxTurns` in that subagent's `AgentDefinition`.